# Flash cards: match the condition to the setting on a Claude Enterprise MCP tunnel

Each card describes something you might find while adding a route (a name mapped to an internal MCP server) to a Claude Enterprise MCP tunnel.

**Front:** The route uses `https://`, and you added the server's certificate authority (CA) to the proxy's image.
**Back:** Set `upstream.tls.include_system_cas` to `true`. A public CA gets the same answer.

**Front:** The route uses `https://` with a private CA that the proxy's image lacks.
**Back:** Point `upstream.tls.ca_file` at a bundle containing the CA, mounted in the proxy's container. CAs already in the bundle must remain.

**Front:** The server's address isn't in an RFC 1918 private range, and `upstream.allowed_ips` has never been set.
**Back:** The RFC 1918 ranges are the default allowed ranges, so add the narrowest range covering the server to `upstream.allowed_ips`. Your list replaces the default and must name the other servers' ranges as well.

**Front:** The Helm chart's egress policy is on, and `networkPolicy.egress.mcpServers` is empty.
**Back:** Add the new server and all the others to this top-level value. Its first entry removes the default rule that allows every pod in the release's namespace.

**Front:** The authorization server has a route and split metadata, but `authorization_servers` in the MCP server's `/.well-known/oauth-protected-resource` omits that route's hostname.
**Back:** Sign-in can fail. Edit the document so that it lists the hostname, and add the connector afterward.

**Front:** The tunnel's page in claude.ai has no **Connect tokens** section.
**Back:** This is a research preview tunnel. A **Beta** badge or **Beta token** signals the same thing. Read the guidance on upgrading from research preview before adding a server.